A district standards coordinator checks generated science lessons and worries that the wording of a standard might be paraphrased along the way. The `k12-lesson-plan-creation` skill in Anthropic's anthropics/k12-teacher-skills repository addresses this in how it fills `lesson.json`, the JSON file that holds a lesson's content. For a science lesson, `shared.subject` is set to `"Science"`. The fields `shared.standard_code` and `shared.standard_text` carry the Performance Expectation verbatim, meaning the standard's code and wording copied exactly. NGSS is the skill's default framework, and `MS-LS2-3` is an example of a Performance Expectation code.

```
shared.subject: "Science"
shared.standard_code / shared.standard_text: the Performance Expectation, verbatim
```

The coordinator can compare `shared.standard_text` word for word with the published standard.